`execution_time_exceeded` is an `error_code` value that the Claude API defines but that the tool search tool doesn't return. Tool search, which lets Claude discover deferred tools on demand, uses a different code for slow runs: a timeout is reported as `unavailable`. The same `unavailable` code appears when the service was unavailable. A handler that waits for `execution_time_exceeded` in a `tool_search_tool_result_error` object will therefore miss every tool search timeout.